"Has anything new crept into what this thing talks to?" asks the operations lead at a car-wash franchise, after a year of configuration changes to its supply-ordering agent. The agent's server runs on self-hosted Claude Managed Agents.

The check has two steps. First, note which hosts the deployment uses for the server's documented destinations. These include the inference provider that answers model calls, the database, allowed MCP servers and Git hosts, listed OAuth authorization servers, token endpoints, credential-issuing and model-listing services, and anything configured, such as an OpenTelemetry collector, identity providers, or a secret manager. Second, look in the egress proxy or firewall log for any other host.

Because the server connects only to those destinations, a leftover host deserves a closer look. The list covers the server alone: workers and the optional egress gateway have separate network access.